A university IT developer is sketching a data model for a dashboard that shows how Claude is configured across Slack. The university has separate workspaces for admissions, research and facilities, each holding many channels. His first draft is a flat table with one row per channel, and it cannot explain where shared behavior originates.

Claude Tag, which is Claude working as a teammate in Slack, keeps settings at three levels. At the top are the organization's Slack defaults in claude.ai. Each Slack workspace sits below them and inherits from those defaults. Each Slack channel then inherits from its workspace.

The dashboard should mirror that chain: defaults, then workspace, then channel. To change and audit workspace and channel settings from code, he uses the Claude Tag API, which is in beta and requires a Claude Enterprise organization. Each setting follows its own inheritance rule along the chain.